**Worked example: sizing a test selection service for a team that runs coding agents**

Suppose a hypothetical team is designing the first version (v0) of a test selection service, which chooses the tests that continuous integration (CI) runs on each pull request (PR). The team perceives its scale as 1,000 CI jobs a day. That figure is invented for illustration, while the reasoning follows Sachin Malhotra's September 14, 2026 article on scaling test impact analysis at Anthropic.

**Step 1: Apply the multiplier.** Malhotra says teams can now start to account for 10-20x the perceived scale in a v0 design. For this team, the target is 10,000 to 20,000 jobs a day.

**Step 2: Check the budget.** His recommendation holds only as long as the budget allows for it. An engineer might object that the target is over-engineering. Malhotra's position is that the concept is starting to slightly fade away, or at least that the bar for it is moving much higher.

**Step 3: Consider PR size.** At Anthropic, Malhotra reports, Claude preferred smaller, more granular PRs, which changed the shape of PRs over time and produced more CI jobs per day. He counts this as another good reason not to run every test against every PR, which is the practice a selection service replaces.

**Step 4: Consider when the jobs arrive.** A daily total hides the pattern within the week. Malhotra observed that the activity floor at Anthropic rose because agents push overnight and on weekends. Bursts persisted as well, since human engineers still drove and approved a significant amount of PRs. If the hypothetical team sees the same pattern, its jobs will not be spread evenly across the day, and its nights and weekends will not be idle.